**Q: Experienced with ML, so I worry about leakage. When an agent hill-climbs a Claude app on an eval, what stops test cases from shaping the prompt edits?**

A separation of roles does. The outer session that runs the loop does not read transcripts itself, and when choosing changes it sees scores only. Transcript reading is delegated to an analyzer subagent, which is given only the train split's traces and score rows. That separation is the data-isolation guarantee: nothing from the held-out test set can leak into a proposed change, because the thing proposing changes never sees anything but train data. Test cases are scored without the analyzer ever opening their transcripts.